**Q: Each response `id` can be continued only once, so isn't it pointless to retry a continue request after the stream breaks?**

It's still the right first move. On a message thread (Messages API beta, header `message-threads-2026-08-12`), a continue request sends only the new messages plus `previous_message_id`. If its stream drops before `message_stop`, send the identical continue request again.

The retry tells you whether you need more. If it returns a 400 with `error_code` `thread_already_continued` or `thread_continue_in_flight`, stop retrying and replay: send the full conversation from your own copy, with `system` and `tools`, in a new request with `"thread": {"type": "create"}`. These errors come before the model runs, so a rejected retry uses no tokens and leaves the thread unchanged.